A site reliability engineer at a news agency filters failures from a bulk Claude job. He guessed the category names from the words "gateway timeout" and "internal server error", and his filters never match anything.

The Claude API uses different strings. In an errored Message Batch result, a gateway timeout is a `GatewayTimeoutErrorObject`, whose `type` is `timeout_error` and whose default message is "Request timeout". The error with the default message "Internal server error" is an `APIErrorObject`, and its `type` is `api_error`. His Python filter, applied to a parsed line `item` with an errored result, becomes:

```python
err = item["result"]["error"]["error"]
if err["type"] in ("timeout_error", "api_error"):
    print(item["custom_id"], err["type"])
```

He compares `type` and not `message`, since the wording of the message can change.